**The backflush check in Claude for Manufacturing**

The backflush check is a test in the `data-consolidate` skill of Anthropic's Claude for Manufacturing plugin, described in the skill's `join-keys.md` reference file. It examines operation actuals, the records of hours booked and quantity completed for an operation on a production work order, and asks whether those hours were posted from the standard instead of being measured. The skill instructs Claude to run the check in code, over every actuals row, once the join is done.